**Q: Does Claude Code have an event for when Claude does a `cd`? And can I limit it to certain folders with a matcher?**

The event exists and is called `CwdChanged`. It runs when a shell command in the main conversation changes the working directory, and Claude executing `cd` is the standard example.

You can't filter it with a matcher, because `CwdChanged` doesn't support matchers and fires on every occurrence. To react only to particular folders, put the condition in your hook script. The input includes `old_cwd` and `new_cwd`, which give the directory before and after the change. The hook has no decision control, so it can't block the move.